**Q: I'm new to Zoom's developer tools. What is the "UI Toolkit" that people mention for video apps?**

The Zoom Video SDK UI Toolkit is a set of ready-made interface components for putting video conferencing into a web application. A developer uses Zoom's components instead of designing and coding the video interface from scratch. The partner-built Zoom plugin for Claude, found in the anthropics/knowledge-work-plugins repository on GitHub, covers the toolkit in its guide to pre-built video UI. That guide calls the toolkit "a complete, production-ready video interface that works across frameworks" and presents it as the answer for someone who has to add video conferencing to a web app quickly.